**Getting `/copy` to work in iTerm2, including from tmux**

For Claude Code's `/copy` command to work in the iTerm2 terminal, with or without tmux, the relevant iTerm2 option is the one labeled "Applications in terminal may access clipboard". Claude Code 2.1.121, which shipped on April 28, 2026, gave users a way to have that option switched on for them. The command that enables it is `/terminal-setup`.